An attorney who has to leave clinic setup partway through keeps the answers given so far. Saying "pause," "stop" or "let me come back to this" prompts Claude to save progress in `~/.claude/plugins/config/claude-for-legal/legal-clinic/CLAUDE.md`, marking unanswered fields `[PENDING]` rather than `[PLACEHOLDER]` and putting a `<!-- SETUP PAUSED AT: [section name] — run /legal-clinic:cold-start-interview to resume -->` comment first. On the next run Claude asks, "Pick up where we left off, or start over?" and does not repeat answered questions. The behavior is defined in the cold-start-interview skill of Anthropic's legal-clinic plugin, in the claude-for-legal repository.